The `confirm` option of the Anthropic SDK's browser toolset takes a hook that asks a person before a tool runs. According to the Browser Toolset Quickstart README in anthropics/claude-quickstarts, this hook goes in the same place as the URL policy, the rule that decides which addresses the model may open. The quickstart's example driver enables no tool that needs a `confirm` hook.